A retry on a second Claude model normally writes the conversation into that model's own prompt cache, and writes cost more than reads. When the retry redeems the token from a refusal, the accounting shifts: the credited tokens count as reads. One such retry reports 32 for `input_tokens`, 264 for `output_tokens`, and these cache counts:

```json
"cache_creation_input_tokens": 0,
"cache_read_input_tokens": 100000
```

The move from the creation field to the read field is the visible effect of a redeemed fallback credit, a beta feature of the Messages API.